Mei, a technical writer polishing her team's Claude Code plugin, has drafted the short label "Authentication method" for one of a command's prompts and wonders whether it is too long. It is. In the AskUserQuestion tool, which slash commands use to ask the user multiple-choice questions, that label is the `header` field. According to the interactive-commands reference in the plugin-dev command-development skill (anthropics/claude-plugins-official), a header should be at most 12 characters so that it displays cleanly. The full wording belongs in the `question` field, and the header only tags it:

```typescript
question: "Which authentication method should we use?",
header: "Auth method",  // Short label (max 12 chars)
```

"Auth method" has 11 characters and fits. Other headers from the reference's example commands, such as "Setup type", "Next step" and "Dependencies", also stay within the limit.